Not every interface change works everywhere in the Zoom Meeting SDK for Web: certain changes can be made in just one of its two views, and some cannot be made in either. A developer who asks how to hide the toolbar, the meeting info or other UI should therefore first be asked which view is in use, the CDN-based Client View or the npm-based Component View. This ordering is the advice of the Meeting SDK reference in the Zoom plugin for Claude.